**Back in 2024 I hit the length limit in an AI chat and had to start over. Is that still the only option when a Claude conversation gets too long?**

No, compaction lets you continue the conversation instead of starting a new one. Claude's context window, the space holding the conversation, has a maximum size. When the window nears that limit, the app asks Claude to summarize the whole conversation so far, and the summary replaces the context that was there before.

The result can make the window feel infinite, but there is a catch. Compaction is a summarization technique, so it may drop details. After it happens, Claude works from the summary of the earlier exchange, and something you said early on might not have made it in.